Project-scope MCP servers, the ones saved in a repository's `.mcp.json`, go through an approval step in Claude Code. The first time someone starts an interactive session in that repository, Claude Code asks them to approve the server, and normally it won't start the server in an interactive session before they do. There is one exception: running `claude -p` with a single prompt skips the approval and starts project MCP servers right away.